**Q: I assumed every Claude Code user on the Claude API sends error reports automatically. Is that wrong?**

It is. On the Claude API, error reports (error messages and stack traces from Claude Code's own internals) are on for Pro, Max and Ultra sign-ins running Claude Code v2.1.198 or later, and off otherwise. Two more conditions must hold: you connect directly to the Claude API, and your organization has no zero data retention or HIPAA agreement.

If you meet all of these conditions and want to opt out, set:

```bash
export DISABLE_ERROR_REPORTING=1
```

Unlike `DISABLE_TELEMETRY`, this variable doesn't disable feature-flag evaluation, so it doesn't affect whether Remote Control is available.